Remove Plugin Installation Setting can be called with curl by a Claude Enterprise organization using the Plugins API:

```bash
curl https://api.anthropic.com/v1/organizations/plugins/$PLUGIN_ID/installation_settings/$TARGET \
    -X DELETE \
    -H 'anthropic-version: 2026-10-21' \
    -H "Authorization: Bearer $ANTHROPIC_API_KEY"
```

Here `$PLUGIN_ID` is the ID of an organization-owned Plugin, prefixed `plugin_`. `$TARGET` is either `organization` or an RBAC Group's ID, prefixed `rbac_group_`. `$ANTHROPIC_API_KEY` holds an Admin API key with the `write:plugins` scope, sent as a bearer token.